**Nested `.claude/skills` directories in Claude Code**

Nested `.claude/skills` directories became a source of loaded skills in Claude Code 2.1.178, released June 15, 2026. Skills kept in such a directory load when work happens on files there. If a nested skill has the same name as another skill, both stay available, because the nested one is displayed in this form:

```
<dir>:<name>
```